Sweeping an inbox, getting a daily rundown, preparing for meetings and keeping a decision log are four jobs covered by skills in one Claude Cowork plugin, which is called Productivity. A person who wants Claude to step through a calendar and collect context event by event doesn't have to design that structure from scratch, because `/start` and the plugin's other personal-planning skills arrive with it in place. Availability can depend on an admin if plugins are admin-managed.